A language teacher arranges her students' video tiles in the order they will read aloud, and she wants every student's screen to match hers. The contractor who maintains the school's meeting app has to find the switch for this.

In the Zoom Meeting SDK, that switch is `EnableFollowHostVideoOrder()` on `IMeetingVideoController`, the meeting's video controller. It makes participants follow the host's video order. The example in the Zoom plugin's Windows advanced video guide uses three calls in sequence: it asks whether the feature is supported, turns it on, and then reads back the state.

```cpp
if (videoCtrl->IsSupportFollowHostVideoOrder()) {
    videoCtrl->EnableFollowHostVideoOrder(true);
    bool isFollowing = videoCtrl->IsFollowHostVideoOrderOn();
}
```

Checking `IsSupportFollowHostVideoOrder()` first means the feature is enabled only where it is supported. `IsFollowHostVideoOrderOn()` returns a `bool` that says whether following is currently on.